**Questions from a first multiagent run on Claude Managed Agents**

These answers concern a team in Claude Managed Agents (beta) where a frontier orchestrator, such as `claude-fable-5-1`, plans a research task and hands the web reading to cheap workers, such as `claude-sonnet-5-5`, listed in its `multiagent` block.

*Can I see delegation while the session is still running?*
Yes. The session event stream, opened in the Python SDK with `client.beta.sessions.events.stream`, carries the events `thread_created`, `thread_message_sent` and `thread_message_received`. Together they let you follow a delegation live instead of waiting for the final answer.

*I wrote a detailed system prompt for the worker. Does the orchestrator read it?*
No. Nothing on the server exposes the workers' prompts to the orchestrator, which knows only what you tell it. Describe the workers' behavior in the orchestrator's own prompt, and make the description accurate. This affects cost as well as quality, because the economics of the pattern rely on it.

*I tested the team on one short question and saw no saving. Is the setup broken?*
Not necessarily, since the test may be the wrong size. The pattern saves money by moving reading from the frontier rate to the worker rate, and a narrow question supplies too little reading to move. Try a task with broad coverage. The Claude Cookbook orchestrator-pattern notebook uses the verification of twenty facts against authoritative sources, which pulls hundreds of thousands of tokens of web pages through a model.